Web search and code execution costs are counted in the spending overview that the Claude Console gives for a selected period. Someone with the Developer, Billing, or Admin role who wants the total for a month, with those tool costs included, opens platform.claude.com/cost. On that Cost page, the overview is the feature named Total Cost Statistics.